**Why 20000 and not a bigger number?**

Python code that wants as much output as possible from `claude-opus-5-6` in a single non-streaming call runs into an SDK rule. Past about 21k tokens, the Anthropic Python SDK requires streaming, which explains the limit chosen here:

```python
client = anthropic.Anthropic()
transcript = "A very long transcript to rewrite..."

response = client.beta.messages.create(
    model="claude-opus-5-6",
    max_tokens=20000,
    messages=[{"role": "user", "content": transcript}],
)

if response.stop_reason == "model_context_window_exceeded":
    print("Valid output, limited by the context window")
```

The parameter subject to that rule is `max_tokens`, and the final check catches a context window that fills before the limit is reached.